**Q: Step 0 in `k12-lesson-differentiation`: what is it?**

It is the skill's routing step, run silently and before anything else. In this skill from Anthropic's k12-teacher-skills repository, Step 0 covers four things:

1. **Subject:** whether the lesson is math, ELA, science or social studies, which determines the reference file to read.
2. **Curriculum:** whether Illustrative Mathematics or OpenSciEd is confirmed.
3. **Connector:** whether the Learning Commons Knowledge Graph tools are available in the conversation.
4. **State:** whether the conversation or the uploaded lesson shows which state the teacher works in.

These results feed later steps. For example, connector availability decides the path that Step 2 takes.